**Member return values in the browser toolset**

A member's signature in the base class `BetaAbstractBrowserToolset20260801` of the Anthropic Python SDK gives its return type. A returned string is text for the model, and an action such as a click should return at most one line. Text from a reading member like `get_page_text` is forwarded uncut, which leaves the driver responsible for limiting its length. Three members differ: the return values of `new_tab`, `switch_tab` and `list_tabs` are not shown to the model, which reads the `browser_state` block instead.